Before writing any summarizing code, a freelance web developer has set aside an afternoon to build a cleaner that pulls the article text out of each downloaded page. He assumes this has to come first.

The Claude Cookbook recipe for summarizing web pages has no parsing or cleaning step. It takes the unprocessed `response.text` from the Python `requests` library and puts it straight into the prompt for the Claude API:

```python
page_content = response.text
prompt = (
    f"<content>{page_content}</content>Please produce a concise summary of the web page content."
)
```

In the recipe's example, Claude Haiku (`claude-haiku-5-5`) received the Wikipedia page on the 96th Academy Awards in this form. It returned a concise summary covering the ceremony's date and host, the top winners, the acting awards, records and reception. The developer can follow the same path for his first version and pass the fetched text along as it is.